**Q: My worry with telling Claude Fable 5.1 "stay in scope" is that it will start cutting corners. Does restricting extras hurt results?**

Not measurably. With Anthropic's suggested scope instruction for coding tasks, unrequested additions and committed test code from Claude Fable 5.1 drop substantially, and task success shows no measurable change. The instruction turns side discoveries into follow-up notes in the summary, with one exception for fixes that the feature depends on. It opens with:

```text
If, while working or testing, you find a pre-existing bug, a performance concern, or behavior the task doesn't mention, don't fix, optimize or extend it in this change unless the requested behavior cannot work without it; report it as a follow-up in your summary.
```

After sentences about ambiguity and tests, its closing line addresses your concern directly:

```text
This is about extras only: implement every behavior the task asks for, completely.
```